Seventeen computer actions have their own tool-use block type in the Claude Messages API (`/v1/messages`). Three involve the keyboard: `key`, `hold_key` and `type`. Eleven involve the cursor or mouse: `cursor_position`, `mouse_move`, `left_mouse_down`, `left_mouse_up`, `left_click`, `left_click_drag`, `right_click`, `middle_click`, `double_click`, `triple_click` and `scroll`. Two capture images, `screenshot` and `zoom`, and `wait` pauses for a duration. The union type that covers all 17 blocks is named `ComputerToolUseBlock`.